To find the most recent day on which anyone in an RBAC (role-based access control) group was active, a Claude Enterprise administrator with a `read:analytics` key can ask the Claude API for grouped rows by sending `group_by[]=rbac_group_id` to `GET /v1/organizations/analytics/users`, the beta List User Activity endpoint. One active member is enough to set the group's day, and a single-day query simply returns the `date` that was asked for. The value appears on each grouped row as `last_activity_date`, provided the organization has last-activity reporting enabled.